**"Generate synthetic test data for your prompt template" (Claude Cookbook)**

"Generate synthetic test data for your prompt template" is a Python notebook in the Claude Cookbook, published by Anthropic on August 16, 2024. It demonstrates how to use Claude and the Claude API to produce synthetic test cases, meaning made-up but realistic values for the placeholders in a prompt template. Those test cases are then used to evaluate how well the template works and to improve it. The notebook calls the API through the `anthropic` Python package, with the model set to `claude-sonnet-5-5`.